After setting approval rules for the built-in tools, the developer of a dental-lab ordering system goes to do the same for her own test-running tool and is about to paste the same nested block into it.

The location differs by entry type in a Claude Managed Agents `tools` list. The permission policy, which governs whether a tool call can pause for approval, is nested under `default_config` for the built-in `agent_toolset_20260401`. On a custom tool it is a top-level key. In Python, with `schema` as the tool's JSON Schema:

```python
tools=[
    {"type": "agent_toolset_20260401",
     "default_config": {"permission_policy": {"type": "auto"}}},
    {"type": "custom", "name": "run_tests",
     "description": "Run the test suite",
     "input_schema": schema,
     "permission_policy": {"type": "auto"}},
]
```

Under `auto`, a call can pause for the developer's approval. When nobody is watching the run, the answer should be `deny`, and code should never answer `allow` to every paused call.